**Verifying that Cowork is running under HIPAA**

Once the Primary Owner has applied the HIPAA configuration (unified or earlier), the administrator who manages members' macOS and Windows computers needs evidence that it took effect for local Cowork tasks. A single managed computer is enough. The administrator asks an Owner whether Cowork is still enabled, quits and reopens Claude Desktop, reads the label in the account menu, and reviews what the monitoring collector receives if Cowork monitoring is in use. Together these steps make up the confirmation check for Cowork (local mode) in Claude Desktop.